**One old result cleared per turn, one cache loss per turn**

A pattern to watch for on the Claude Messages API: every fresh ordinary tool result pushes out an older one, and the prompt cache is invalidated again and again. It can happen when results of async tool calls (those answered first with `status: "running"`) hold the prompt above the default `input_tokens` trigger. Tool result clearing, `clear_tool_uses_20250919`, leaves those calls and results in place whether they're finished or not. To make clearing happen in bigger batches, add `clear_at_least`.